Picking a 5-series or preview model for a migrated agent means choosing among five families. Haiku has one option, `claude-haiku-5-5`. Sonnet has `claude-sonnet-5`, `claude-sonnet-5-5` and `claude-sonnet-5-6`. Opus has `claude-opus-5`, `claude-opus-5-5` and `claude-opus-5-6`. Fable has `claude-fable-5`, `claude-fable-5-1` and `claude-fable-5-2`. Mythos has `claude-mythos-5`, `claude-mythos-5-1`, `claude-mythos-5-2` and `claude-mythos-preview`. Every ID named here is supported by Claude Managed Agents, the beta product that replaces a hand-written agent loop.